**One invalidation instead of a continuous one**

A prefix that stays byte-identical over several turns, breaks once and then settles again is far friendlier to prompt caching than one that shifts every turn. A Claude computer use agent gets the first pattern by removing old screenshots in batches, and the second by dropping them singly as they age. Anthropic attributes the reputation of rolling buffers (keeping only recent screenshots) for breaking caching to that single-drop version, and recommends batch pruning in "Best practices for computer and browser use with Claude," dated May 13, 2026.